**A provisioning tool with a real remove step**

Luis is writing a Rust provisioning tool that adds, reads, changes and removes key records in his company's Claude Platform organization. The records in question are external keys, a resource separate from the organization's API keys. The Anthropic Rust SDK manages them through the beta resource `client.beta().organization().external_keys()`, which has a method for each step.

On `/v1/organizations/external_keys`, `create(ExternalKeyCreateParams)` is a POST and `list(ExternalKeyListParams)` is a GET. On `/v1/organizations/external_keys/{external_key_id}`, `retrieve(ExternalKeyRetrieveParams)` is a GET, `update(ExternalKeyUpdateParams)` is a POST, and `delete(ExternalKeyDeleteParams)` is a DELETE. Awaiting `create`, `retrieve` or `update` returns a `BetaExternalKey`, and `list` returns a page, `Page<BetaExternalKey>`. Luis handles the remove step separately because `delete` returns its own type, `ExternalKeyDeleteResponse`.

```rust
// params is an ExternalKeyDeleteParams;
// awaiting yields ExternalKeyDeleteResponse
client.beta().organization().external_keys().delete(params).await
```